**Unified Claude: one place for chat and Cowork**

On October 8, 2026, Anthropic announced the public beta of unified Claude, which admins on Team and Enterprise plans could opt in to. The product joins two ways of working that had been separate, chat and Cowork, into a single place. Members of an organization that uses it no longer have to pick between the two before they begin.

The design rests on a simple sequence. Each conversation in unified Claude opens as a chat. If the task turns out to require running code or handling files, Claude carries on within that same conversation, now in a cloud environment that Anthropic manages. The member does not open a second conversation at that point, because the thread that began as a chat is the one that continues.

Consider a member who starts by asking Claude a question and then needs work done on a file. The question is handled as a chat. Once the task involves the file, the conversation proceeds in the Anthropic-managed cloud environment, and the member never had to decide at the outset whether this was a job for chat or for Cowork.

The beta runs on web, desktop and mobile for Team and Enterprise organizations. At the time of the October 8, 2026 announcement, it was not yet open to organizations that use HIPAA, customer-managed encryption keys (CMEK) or zero data retention (ZDR).